**Terse one:** Claude Managed Agents, `session.usage` event. Tokens aside, what in there relates to money?

Two fields do. `list_cost` is an object shaped `{amount, currency}`, and it is rounded to the nearest cent. `active_seconds` is the figure on which runtime cost is priced. When threads run concurrently, their overlap counts once in `active_seconds`, so two threads that are active during the same ten seconds contribute ten seconds, not twenty. Both fields sit beside the session's cumulative token totals, which means that a single `session.usage` event gives you token volume, tracked list cost and the time basis for runtime pricing. The session object's `usage` field holds the same totals.